**Q: I'm the admin at a mid-sized company and was told to "set up the LLM gateway for Claude Code." Does Anthropic's rollout process include installing the gateway software?**

No. The Claude Code rollout begins once a gateway product is already deployed. An LLM gateway is the service that receives Claude Code's requests and forwards them to your model provider, and you deploy and operate it by following its vendor's documentation.

Your work as administrator has four parts: configure the gateway to forward what Claude Code sends, issue developer credentials, distribute the configuration through managed settings, and verify the rollout. The product you deployed also has to meet Claude Code's gateway requirements, such as streaming responses and routing Claude model names.